**Q: Sensitivity labels sound like a privacy setting. If I set Privacy to "Can manage" on a custom role in Claude Enterprise, that member can set them up, right?**

That's a reasonable guess, but the Privacy admin permission doesn't cover sensitivity labels. Both parts of the setup, connecting a Microsoft Entra tenant and choosing which labels to block, remain Owner-only in a Claude Enterprise organization. Privacy at the Manage level covers other work: editing retention periods, running data exports, changing sharing settings, and configuring geolocation, US-only inference, and encryption. A member with that permission can do all of those things on the Data and privacy page, while an Owner or Primary Owner handles the Entra connection and the label choices.